Keeping API documentation, system diagrams, and runbooks matched to what the code actually does is a job Anthropic says an agent can perform. An agent of this kind follows changes to the code, understands the architectural decisions involved, and revises technical documentation automatically. Anthropic's term for it, used in the guide "Scaling agentic coding across your organization" (insights as of August 2025), is a continuous documentation engine.